**Worked example: retiring the first Docker Compose host of an MCP tunnel**

A team runs a Claude Enterprise MCP tunnel on two Docker Compose hosts. Host A is the first host, where setup issued the server certificate. Host B was added later and uses A's certificate and certificate authority (CA). The team wants to retire A and keep B, so the CA has to move.

After recording the CA fingerprints of both installs, they make B the first host. They copy everything in A's `data/` directory to B except `connect-token`, preserving owner and mode. They delete the transfer copy but keep their backup of `data/`. The daily renewal moves to B, and both containers on B are created again.

Next, a member of the organization opens the connector in claude.ai, clicks **Connect**, and asks Claude to use one of its tools. Within 2 minutes, the team runs this in B's deployment directory:

```bash
docker compose logs --since 2m mcp-proxy | grep "request completed"
```

They repeat the call until B logs status `200` or `202`. Then they stop A from its own directory:

```bash
docker compose stop tunnel-client && docker compose down
```

A's daily renewal comes off its schedule, and `docker compose ls -a` shows no other project from that directory. An Owner revokes A's tokens. The CA stays, because B uses it.

Finally, they confirm that the CA is on B and delete A's credentials, giving the full path so that no other directory named `data` is affected:

```bash
sudo rm -r /path/to/mcp-tunnel/data
```

The backup is kept while an install still uses the CA.